`Params`, exposed publicly by `BetaToolRunner`, lets Go code adjust the request that the runner sends next. `BetaToolRunner` is the beta component of the Claude API's Go SDK that automates the loop of tool calls and results. The field is useful while stepping through a run with `NextMessage()` or `All()`: the program reads a message, and if what it sees calls for a different follow-up request, it makes the change through `Params` before the runner continues.